**Which `values.yaml` keys point the MCP tunnel chart at images I built with our forward proxy's CA? I was going to add fresh top-level blocks.**

Reuse the `gateway` and `tunnel` keys that the file already has. On a Helm install of the Claude Enterprise MCP tunnel, set `repository` and `digest` for each image you built:

- `tunnel-gateway`: under `gateway.image`
- `tunnel-client`: under `tunnel.client.image`

List a pull Secret under `imagePullSecrets`, and create that Secret before you deploy. When you render the chart, confirm that the images show your digests. If you haven't written this install's files yet, just record each image's repository and digest for now.